Amara teaches an evening programming class and demonstrates Claude Code on a projector. She would rather point and click on menus so students can follow what she picks, whether she is changing models or answering a permission request.

Fullscreen rendering in the Claude Code CLI, currently a research preview, makes these menus clickable. In a select menu, such as the one `/model` opens or a permission prompt, clicking an option chooses it. If a click fails to choose the option, she should click again or fall back to the keyboard.

Multi-select menus, where several answers can be picked, work in two steps: each click toggles an option, and clicking the submit button confirms the set. When a menu offers a free-text row, clicking that row lets her type her own answer.